**How long a Claude Code subagent may stall**

Ten minutes, written as `600000` milliseconds, is the stall timeout that Claude Code applies to subagents out of the box. One thing moves that default on its own: when the stream watchdog is on and you increase `CLAUDE_STREAM_IDLE_TIMEOUT_MS`, the stall default climbs with it. Workflow agents fall under the same timeout from v2.1.286 onward. To choose the value yourself, put a millisecond count in `CLAUDE_ASYNC_AGENT_STALL_TIMEOUT_MS`, for example under the `env` key of a settings file:

```json
{
  "env": {
    "CLAUDE_ASYNC_AGENT_STALL_TIMEOUT_MS": "900000"
  }
}
```